`AnthropicAwsClient` is the beta C# client for Claude Platform on AWS, configured through the `AwsClientOptions` properties `ApiKey`, `AwsAccessKey`, `AwsSecretAccessKey`, `AwsProfile` and `AwsRegion`. Its Go counterpart, also in beta, is created with `anthropicaws.NewClient()` and writes the acronyms in capitals: `APIKey`, `AWSAccessKey`, `AWSSecretAccessKey`, `AWSProfile` and `AWSRegion`. In both languages these cover an API key, an AWS access key and secret, a named profile and the region.

```bash
# C#
dotnet add package Anthropic.Aws

# Go
go get github.com/anthropics/anthropic-sdk-go/v2/aws
```